**Q: How do I tell whether a Claude Code session is a normal one or a background job?**

Run `/status`. Claude Code 2.1.221 changed that command to show the session kind. A session is reported either as `interactive` or as a background job, and a background job is described as `attached` or `unattended`. That gives three values to look for in the `/status` output: `interactive` means that the session is not a background job, while `attached` and `unattended` both mean that it is one.